`BetaConnectorRequestStatus` is the type that describes the status of a Connector Request, an organization's record of members asking for a directory connector, in the Claude platform's beta Connector Requests API. It is a string with exactly three possible values: `"approved"`, `"denied"` and `"pending"`.

```
BetaConnectorRequestStatus = "approved" or "denied" or "pending"
```